**Finishing the Claude LTI setup inside Claude**

After the developer key is created and the app is installed in Canvas, one stage of the Claude LTI setup remains, and it happens in Claude for Education. An administrator of the Claude for Education organization opens https://claude.ai/admin-settings/connectors, which is the **Organization settings > Connectors** page. The entry to enable there is named **Canvas**, and its button reads "Enable."